**Plan mode when bypass permissions is available**

In Claude Code's plan mode, the handling of a shell command depends on the session, and the first matching case applies. The first case is an interactive terminal session with bypass permissions available. There, commands that Claude runs while planning can execute with no permission prompt and no review by the auto mode classifier, the model that otherwise checks actions in your place. Some actions still prompt, as they do under `bypassPermissions`, and a shell command run during planning can change your files.